California, New York, Massachusetts and Washington are the states where state law most often changes a federal back-pay result, according to the wage-hour-qa skill in the employment-legal plugin of Anthropic's claude-for-legal repository. Many states, it notes, reach further back than the FLSA, apply daily overtime or double-time multipliers, or define the regular rate differently. Claude is told to mark each place where state law compounds the federal rule with a higher cap or replaces it with a different rate.